**Worked example: a Zoom User OAuth login in Express.js, from redirect to dashboard**

The Zoom plugin, kept under `partner-built/zoom-plugin` in Anthropic's knowledge-work-plugins repository, has a REST API authentication guide with a complete Express.js example of User OAuth 2.0, the method for apps that act on behalf of individual users. The example uses `express`, `axios` and `crypto`.

A user begins at `/auth/zoom`. The route creates a random `state` string, keeps it in the session, and sends the browser to Zoom:

```javascript
const state = crypto.randomBytes(16).toString('hex');
req.session.oauthState = state;

const authUrl = new URL('https://zoom.us/oauth/authorize');
authUrl.searchParams.set('response_type', 'code');
authUrl.searchParams.set('client_id', ZOOM_CLIENT_ID);
authUrl.searchParams.set('redirect_uri', REDIRECT_URI);
authUrl.searchParams.set('state', state);

res.redirect(authUrl.toString());
```

When Zoom returns the user to `/auth/zoom/callback`, the handler checks `state` before it does anything with the code. A value that differs from `req.session.oauthState` ends the request with HTTP 400 and the text "Invalid state".

A matching value lets the handler trade the authorization code for tokens. It POSTs to `https://zoom.us/oauth/token` with this body:

```javascript
`grant_type=authorization_code&code=${code}&redirect_uri=${REDIRECT_URI}`
```

The request carries an `Authorization: Basic` header holding the base64 encoding of the client ID and client secret joined by a colon, along with `Content-Type: application/x-www-form-urlencoded`. A failed exchange is logged through `error.response?.data` and answered with HTTP 500 "Authentication failed".

On success, the tokens are saved for the user, under a comment that reads "Store tokens securely (database)":

```javascript
await storeTokens(req.user.id, {
  accessToken: access_token,
  refreshToken: refresh_token,
  expiresAt: Date.now() + (expires_in * 1000)
});
```

The relative `expires_in` value is converted into an absolute `expiresAt` timestamp, and the browser is then redirected to `/dashboard`.